Maintainers of an open-source charting library have Claude write tutorials. They want code samples and section headings kept, but not scattered bold text or a list for every thought. A blanket "no formatting" rule would remove too much.

Detailed formatting guidance in the prompt gives finer control over Markdown, allowing some elements and restricting others:

````text
Use standard paragraph breaks for organization and reserve markdown primarily for `inline
code`, code blocks (```...```), and simple headings (## and ###). Avoid using **bold**
and *italics*.

DO NOT use ordered lists (1. ...) or unordered lists (*) unless: a) you're presenting
truly discrete items where a list format is the best option, or b) the user explicitly
requests a list or ranking
````

Strictness at this level can, depending on the model, suppress structure the content needs. On Claude Fable 5.1, remove it or use a shorter rule; on Claude Sonnet 5.6, drop the anti-list rules if you want lists.